An on-call support engineer is paged about a Zoom captioning service, and its log shows only bare numbers: 0 on some connection attempts, and 3, 8 or 16 on others. She needs to know what each one means.

These are Zoom RTMS status codes, listed in the troubleshooting guide of the partner-built Zoom plugin in Anthropic's knowledge-work-plugins repository:

| Code | Name | Meaning |
|---|---|---|
| 0 | `STATUS_OK` | Success |
| 3 | `STATUS_INVALID_SIGNATURE` | Invalid signature |
| 8 | `STATUS_DUPLICATE_SIGNAL_REQUEST` | Already connected (signaling) |
| 16 | `STATUS_DUPLICATE_MEDIA_DATA_CONNECTION` | Already connected (media) |

A handshake failing with 3 sends her to the signature generation code. Codes 8 and 16 both report an existing connection and differ in which socket is involved, signaling for 8 and media for 16. The guide ties duplicate connections to slow webhook responses, which make Zoom retry.